`streamStreaming` is the first call in the Claude Managed Agents reconnect pattern for the Anthropic Java SDK, where sessions are under `client.beta()`. It opens the session's event stream in a try-with-resources block, and the open stream buffers live events. While it buffers, the code reads history through `list(session.id()).autoPager()`. Iteration over the stream begins only after the history loop ends.

```java
try (var stream = client.beta().sessions().events().streamStreaming(session.id())) {
    for (var past : client.beta().sessions().events().list(session.id()).autoPager()) {
        // record each past event's id
    }
    for (var event : stream) {
        // handle live events not already seen
    }
}
```

Iterating the stream directly requires Java SDK 3.3.0 or later.